**Can Claude in the desktop app actually work with our Salesforce records, or do we have to build something ourselves?**

There is a ready-made route. Two pieces work together: the Salesforce plugin and Salesforce's hosted MCP (Model Context Protocol) server. With both in place, Claude in Claude Desktop can work with your organization's Salesforce records.

An admin does the setup in one of two places. The first is the Enterprise Admin Console at claude.ai, under **Desktop 3P** in Organization settings. The second is managed configuration, delivered through MDM or a bootstrap server. The marketplace that carries the Salesforce plugin is one of the preconfigured plugin marketplaces that Claude Desktop offers, so in the console the admin picks it from the partner list.